`.mcp.json` at the root of a Claude Code plugin declares the plugin's MCP servers, which give Claude tools from an external system. It has the same shape as a project `.mcp.json`. This one declares a server named `db`:

```json
{
  "mcpServers": {
    "db": {
      "command": "node",
      "args": ["${CLAUDE_PLUGIN_ROOT}/server.js"]
    }
  }
}
```

The `mcpServers` wrapper is optional, so `db` may also sit at the top level of the file.